# Design note: a conversation summarizer for a team that doesn't manage IAM roles

**Context.** An internal tools team at a large company wants a Python job that condenses chat histories with Claude Opus 4.6 on Amazon Bedrock's `bedrock-runtime` endpoint. The team administers no AWS credentials or permissions.

**Authentication.** The job uses a bearer token. Bedrock accepts one in place of AWS credentials, an option suited to corporate teams that need access without handling AWS credentials, IAM roles or account-level permissions. The Python client takes the token through `api_key`.

**Summarization.** Compaction on demand, a beta feature, summarizes a conversation. A request needs both the beta name `compact-2026-09-04` and the parameter `compaction={"type": "summarize"}`. The call goes through `client.beta.messages.create`, and the SDK moves the contents of `betas` into the body of the InvokeModel request.

```python
from anthropic import AnthropicBedrock

client = AnthropicBedrock(api_key="your-bearer-token", aws_region="us-west-2")

response = client.beta.messages.create(
    model="global.anthropic.claude-opus-4-6-v1",
    max_tokens=16000,
    betas=["compact-2026-09-04"],
    messages=[
        {"role": "user", "content": "Suggest sections for an onboarding guide."},
        {"role": "assistant", "content": "Accounts, Tools, and First week."},
        {"role": "user", "content": "Now outline First week."},
    ],
    compaction={"type": "summarize"},
)
print(f"Stop reason: {response.stop_reason}")
```

Adopting another beta later means swapping the name in `betas` and replacing `compaction` with that beta's parameter.

**Dependency pin.** The build installs `pip install -U "anthropic[bedrock]<2"`, the last major version before API version `2026-10-21`. Models numbered 4.6 or lower lack support for that API version on Bedrock and can return a 400 error when a request sends it.

**Companion service.** A TypeScript service, installed with `npm install @anthropic-ai/bedrock-sdk@0` for the same reason, passes its token as `apiKey`:

```typescript
import AnthropicBedrock from "@anthropic-ai/bedrock-sdk";

const client = new AnthropicBedrock({
  apiKey: "your-bearer-token",
  awsRegion: "us-west-2"
});
```